The call `client.beta.organization.rbac_groups.list(limit=20)` in the Anthropic Python SDK maps to the Admin API's `GET /v1/organizations/rbac_groups`. It returns a Claude Enterprise's groups of both kinds: `direct` groups, created by the enterprise, and `scim` groups, managed by its identity provider. Only `direct` groups can be modified. The endpoint's scope on an Enterprise Admin API key is `read:rbac_groups`, and the read-only `read:org_audit` scope can call it too.

```python
client = anthropic.Anthropic()

groups = client.beta.organization.rbac_groups.list(limit=20)

for group in groups:
    print(f"{group.id}: {group.name} ({group.source_type})")
```